Lucía has inherited a newsroom summarizer written in TypeScript. It calls Claude Opus 4.1 on Amazon Bedrock, and her editor wants to know whether that choice is still current and what the installed SDK knows about newer options.

The release history of `@anthropic-ai/bedrock-sdk`, Anthropic's TypeScript Bedrock SDK, answers with three dates:

- Version 0.24.0 (2025-08-05) removed older deprecated models.
- Version 0.30.0 (2026-06-05) marked Claude Opus 4.1 as deprecated.
- Version 0.34.0 (2026-09-28) added the model `claude-sonnet-5-5`.

Lucía can report that Claude Opus 4.1 was marked deprecated in June 2026, and that the SDK has removed deprecated models in the past. If the newsroom decides to try `claude-sonnet-5-5`, she should upgrade the package to 0.34.0 or later, the release that added it.